# How to Fix a Zoom "does not contain scopes" Error

These steps follow the Token and Scope Troubleshooting guide in the Zoom plugin, a partner-built Claude plugin in Anthropic's knowledge-work-plugins repository. The guide groups `does not contain scopes:[...]` with three other symptoms: `Invalid access token`, `Access token is expired`, and an integration that "works for me but not for other users/accounts". A scope is a permission attached to an OAuth access token.

**1. Record the failing call.** Token scope errors are endpoint-specific, so the guide asks for three pieces of evidence. The first is the HTTP method and path, as in this example:

```
GET /v2/users/me/token?type=zak
```

The second is the full error response body that Zoom returned. The third is the token's `scope` string, if the token response includes one.

**2. Look up what the endpoint requires.** The guide's instruction is "Do not guess scopes." Find the endpoint in the plugin's `zoom-rest-api` references to learn its required scopes. For role-based access control (RBAC) and scope validation strategies, consult `general/references/authorization-patterns.md`.

**3. Add the missing scopes.** Compare the required scopes with the `scope` string recorded in step 1, where one was available, and add to the app whichever ones are absent.

**4. Reauthorize users of a User OAuth app.** When scopes are added after users have already installed or authorized the app, those existing users may need to reauthorize before the new scopes are granted. For User OAuth, the guide therefore states the fix as two actions in sequence: add the missing scopes, then reauthorize users.